**New to finance plugins here. With Aleph connected to Claude, what can I actually do, and can I see where a number came from?**

Aleph's Claude Marketplace listing names four kinds of work. You can ask questions in plain language, build reports, run analysis, and power automations across tools. All of it draws on the live finance data that Aleph connects to Claude, which the listing says comes from 200+ integrations such as ERP, CRM and HR systems, spreadsheets and data warehouses.

On tracing numbers, the listing says this work comes "with every output traceable back to the source". By Aleph's description, then, an answer, report or analysis can be followed back to the data it was drawn from.